**Q: Our plugin passed the upload in Claude for Government with no errors. That means the skills inside it were vetted, doesn't it?**

It doesn't. For a plugin package, the upload on the **Plugins** card checks packaging, not skill content. A clean upload tells you that the package met the format rules, such as those for its manifest, folders and file types. It tells you nothing about what the skills say.

Read each skill before you add it, whether you upload it on its own or inside a plugin. As the tenant administrator or organization owner, you are responsible for the plugins you distribute to members in Claude for Government, with or without a **Runs code** marker.